**`tags={"team": None}` removes a project tag**

`tags={"team": None}`, sent as `null`, makes `projects.tags.update` in the Python SDK remove the `team` tag from a claude.ai project and return the remaining tags (Claude Enterprise Admin API, beta). Two cautions apply. Usage during the time the project has no value for that tag key remains untagged in reports even once the tag is set again. An archived tag key or value also prevents setting the tag again.

```python
import anthropic

client = anthropic.Anthropic()

project_tags = client.beta.organization.apps.projects.tags.update(
    "claude_proj_01KGp4eZNug9ri4kE35RSppq",
    tags={"team": None},
)
```